**A `404` from the Claude Tag API doesn't prove that a channel is nonexistent**

When the beta Claude Tag API (Claude Enterprise only) returns `404` for a Slack channel or workspace, the item may be real but outside your organization's reach. Nonexistent items and items that aren't yours produce the same response. What makes a workspace and its channels yours is an active connection, created in claude.ai by an organization owner. Claude Tag treats that active connection as ownership.